The tool definition for `computer_toolset_20260801` needs only its type:

```json
{"type": "computer_toolset_20260801"}
```

It takes no beta header, no `name` and no display size. This toolset replaces `computer_20251124` where that type returns a 400: Claude Opus 5.6, Claude Sonnet 5.6, Claude Opus 5.5 on the Claude API, and Claude Fable 5.2 and Claude Mythos 5.2 outside Amazon Bedrock. The agent loop also has to be updated so that it handles member tool calls.